**Finding credit additions from last spring**

A finance officer at a county library system wants to list the times credits were added to her organization in Claude for Government. Her downloads used to reach back only a month or three, so she saved a copy regularly and pasted the copies together. She also deleted blank files from each archive by hand.

Release 2026.12.16.1 changed both behaviors on an organization's **Analytics** page. The **Credit top-ups** export no longer stops at the last 30 or 90 days, so older top-ups aren't cut off by that window. The release also removed empty credit files from the **Download** menu and from its ZIP archive.

She can open the organization's **Analytics** page, use the **Download** menu, and take the **Credit top-ups** export. If a credit file is absent from the menu or the ZIP archive, it may be because the file would have been empty.